**Why a `text` block can come back empty**

Claude's apps add notes for the assistant to a user's message, and the user is not shown them. When the Claude Compliance API returns the transcript of a remote session (a Cowork session in an Anthropic-managed cloud environment), some of these notes are withheld, while any other added text arrives in full.

```
GET /v1/compliance/apps/sessions/remote/{claude_remote_session_id}/messages
```

A withheld note still leaves a trace in the response from this endpoint: its `text` block is present but empty, and it carries `added_as_context: true`.